Before Claude can make artifacts for you, one capability has to be switched on. On Team and Enterprise plans, look under Organization settings > Capabilities. On Free, Pro, Max, or Ultra, look under Settings > Capabilities. The setting is named Cloud code execution and file creation, or Create and edit files if you have the updated Settings layout. An artifact is a shareable piece of work such as a deck or dashboard, and all six plans can create one in a chat. Any plan that includes Claude Code supports artifacts there too.